**Our security team sent back my design doc for an Anthropic Compliance API integration, saying that a list of endpoints isn't an architecture. What is missing?**

Three decisions are missing, and all of them are independent of the endpoints you call. The first is how your client consumes the Activity Feed, the Compliance API's stream of `Activity` records: either by polling time windows or by reading incrementally from a saved cursor. The second is how the output correlates with your security information and event management (SIEM) system, so that activities can be matched with events already stored there. The third is where long-term copies of activity and content will live. Give each one its own heading and weigh the tradeoffs separately from the endpoint reference.